**`scheme://host:port`: the upstream value pattern**

`scheme://host:port` is the exact form that each value in `routes` must take in the MCP tunnel proxy on Claude Platform (research preview). The port is mandatory, and a path is not allowed:

```yaml
routes:
  wiki: http://10.0.0.21:8000
```

A value that includes a path is rejected at config load with `invalid upstream (must be scheme://host:port)`.